**Q: So once the customer has a PIN in Zoom Cobrowse, the agent types it in, my backend checks it, and then the agent gets a token. Do I have that right?**

Yes. In the typical production flow that the zoom-cobrowse-sdk skill lays out (it belongs to the partner-built Zoom plugin in `anthropics/knowledge-work-plugins`), the agent has `role_type=2` and joins second. The agent enters the customer's PIN. Your backend validates both the PIN and the session state, then returns an agent JWT. With that token, the agent opens the Zoom-hosted desk iframe. The alternative is BYOP mode, short for Bring Your Own PIN, in which the agent uses a custom agent UI built with the npm distribution instead of the iframe.